**Showing the admin's reasoning next to an accepted risk**

*Our SIEM view lists `accepted_risk` attestations. Which field holds the explanation that the admin typed?*

None does. The Compliance API's Activity Feed leaves out the comment saved with a Security posture attestation, and it carries no mark that a comment exists.

A comment edit shows up only indirectly. Changing a comment takes a new save, and the feed records it like any other save with the same value: an `org_security_control_attestation_updated` activity with `action` set to `renewed`. With a `created_at` on or before October 23, 2026 (UTC), such a save can appear as `changed` with `status` equal to `previous_status`. Nothing in the activity distinguishes a comment edit from a plain re-save.